**How to set up a brand project in Claude**

In Claude, a project stores the files and instructions you reuse, and each chat you start in it draws on them. A brand project means you stop pasting guidelines and approved lines into new chats. The same steps work for a project built around one launch or a long-running campaign.

1. Open Projects and click New project.
2. Give it a name, such as Brand voice. If a Project coordinator switch appears, make sure it is off, because the project can be shared with your team only with that switch off. Click Create project.
3. Add your brand guidelines, approved lines and a customer story with the approved quote and numbers marked.
4. Write the project instructions, adjusting the details to your team:

```
Treat the brand guidelines as rules and use approved lines word for word. Take quotes, figures, and customer names only from the files in this project, and tell me when they don't have what a piece needs.

Anything in a file marked DRAFT or EMBARGOED stays out of copy until I say it is public. Do not post or send anything.
```

5. Start new chats about launch work in this project from now on.

On Team and Enterprise plans, you can share the project with teammates such as channel leads, so everyone writes from the same files. Each person you share it with can open those files. The EMBARGOED instruction tells Claude what to keep out of copy, but it does not hide a file from colleagues, so leave out any embargoed material they shouldn't see yet.